**`user_profile_not_billable` with nothing left to fix**

A `403 user_profile_not_billable` can persist in Claude Platform linked billing (beta) even though the customer displays as **Linked** and your Claude API request is correct. This is the fourth and last cause to consider, after the credential, the operator-only authentication setting and the customer's organization. Only Anthropic can see what is wrong. Take the ID of one refused request and pass it to Anthropic support, or to your Anthropic account team if you have one.